`/cd` moves a Claude Code session to another directory. In v2.1.246 or later, the move also affects environment variables: Claude Code applies the `env` values from the new directory's project settings (`.claude/settings.json`) and local settings (`.claude/settings.local.json`). These values are layered on top of the ones that came from the previous directory, so the earlier directory's values form the base that the new ones are added to.